Say a hillclimb eval report should show cost and web searches as its runtime columns, plus a criterion you define yourself. The built-in adapter handles this, so no custom one is needed. Write entries shaped `{ id, label?, unit? }` under `perf_fields`, and your criteria under `metrics`. Both are passed through when present in `.claude/hillclimb/<flow>/_state.json`.

```json
{
  "metrics": [{ "id": "correct", "kind": "binary" }],
  "perf_fields": [
    { "id": "cost_usd", "label": "Cost" },
    { "id": "web_searches" }
  ]
}
```